**One request, browser and desktop tools together**

An agent that collects data from a website and then enters it into a desktop program may declare two tools at once, and its token budget then needs two entries. The computer use tool has separate token costs, as do the bash tool, the text editor tool and custom tools. None of them is included in the figures for the browser use tool, `browser_toolset_20260801`, so each one is added individually when estimating a Claude API request.